At month end, Priya in finance has to charge AI coding costs back to each department, and a single total does not tell her who should pay what.

For Claude Code on Google Cloud, Anthropic recommends the OTEL_RESOURCE_ATTRIBUTES environment variable, which carries an organization's own cost center and department labels. Priya asks the platform team to set it with values like these:

```
OTEL_RESOURCE_ATTRIBUTES=department=engineering,cost_center=eng-123
```

Claude Code adds these tags to every OpenTelemetry metric and event that it exports, so usage can be filtered and aggregated by department or cost center. The metrics arrive with the custom attributes in Google Cloud Monitoring, or in another monitoring solution such as Grafana or Splunk. Priya can then group usage by `cost_center` in whichever tool her company already runs.